Two recurring Claude jobs run in the cloud for a bike-share operator. One writes a morning summary for the dispatch team, and the other reviews the app's codebase overnight. The developer's transcript browser shows the summaries every day but almost never the code reviews, so he suspects a bug in his script.

The difference comes from the kind of task. His browser reads the Compliance API's remote session list, which is available to Claude Enterprise organizations. That list returns cloud runs of Cowork scheduled tasks, such as the dispatch summary. It does not return most runs of Claude Code cloud scheduled tasks, such as the code review. One exception exists: the list can return a run that belongs to a project in the new projects experience.

He should label the browser's coverage accordingly and not read a missing Claude Code run as evidence that the job failed.